On a home renovation estimator, a spinner reads "asking the expert" and flips to "advice in" as soon as the expert's thread goes quiet. Occasionally the app flips the label, looks up the advice record, and finds none there yet.

The estimator runs on Claude Managed Agents (beta), where the expert is an advisor, a model consulted mid-turn in a thread named `anthropic.advisor`. The app is treating `session.thread_status_idle` and `session.thread_status_terminated` as proof of delivery, and neither is. The advice itself is the `agent.thread_message_received` event with `from_agent_name` set to `anthropic.advisor`, and it may arrive after either status event.

The label should change to "advice in" only on that message event, and the client should keep reading after the advisor thread ends. Termination can also come with no advice at all: a session-level `user.interrupt` during a consultation terminates the advisor thread with nothing delivered.